A clinical researcher finds Claude useful but notices a ceiling. He types a request, reads the reply, types the next request, and the moment he leaves for rounds, everything stops. The Claude Academy course AI Fluency for Scientists (beta) explains why: in a chat you direct every step, so the AI saves you time only while you are there. The alternative it teaches is working agentically, which means handing over a whole workflow and knowing whether the result can be trusted. The part called "Learn to work agentically" covers both halves. At its end, the researcher would have a tested skill that does part of his work the way he would, and an agent that reports on his field every week.